**A pairing session on Claude token numbers and stream IDs (Anthropic Python SDK)**

Priya had been asked to show prompt sizes in an internal editor, and Tomas sat with her for the first hour.

"The editor needs a number while the user is still typing," she said. "Do I have to send the message first?"

Tomas said no and typed a call to `count_tokens`, which takes `model` and `messages` and counts tokens ahead of a request:

```python
from anthropic import Anthropic

client = Anthropic()
prompt = [{"role": "user", "content": "Hello, world"}]

count = client.messages.count_tokens(model="claude-opus-5-6", messages=prompt)
print(count.input_tokens)  # 10
```

"That gives `10` for this one message on `claude-opus-5-6`," he said. "Once the request has run, the exact usage is on the response. Print `message.usage` after `client.messages.create()` and you get something like `Usage(input_tokens=25, output_tokens=13)`, with input and output listed separately."

Priya then mentioned that the editor streams its replies and that her logging line crashed. She had taken the message from `stream.get_final_message()` and read `_request_id`, the property that holds the identifier of the request.

"A message built from a stream raises `AttributeError` there," Tomas said. "So does a nested object. `message._request_id` works on the top-level object that `create()` returns. With the streaming helper, ask the stream while you are inside the `with` block."

```python
with client.messages.stream(
    max_tokens=1024,
    messages=prompt,
    model="claude-opus-5-6",
) as stream:
    message = stream.get_final_message()
    print(stream.request_id)
```

She noticed that the stream's attribute has no leading underscore and wrote both spellings in her notes: `message._request_id` for a plain call, `stream.request_id` for `client.messages.stream(...)`.